Ahead of a quarterly review, a research director has to compare several lines of work and suggest which to continue. Finding the records is only the first step for him. He needs to know whether an assistant linked to the lab's data can help with the write-up and the comparison too.

The Revvity Signals AI listing in the Claude marketplace says it goes beyond search. It names five outputs that can be generated: insights, summaries, reports, comparisons and recommendations. Comparisons, reports and recommendations match what the director has to prepare.

The listing also states what these outputs rest on. They are "grounded in trusted scientific data, provenance and workflow context". Provenance means where a piece of data came from. These are the listing's claims about the product, which connects Claude.AI assistants to the Revvity Signals scientific intelligence platform.